`getPrevious()`, called on an `Anthropic\Core\Exceptions\APIConnectionException`, shows why a connection to the Claude API failed or timed out in the Anthropic PHP SDK. The method returns the underlying exception. When no underlying exception exists, it returns `null`, so code that inspects the result should allow for that value.